# Writing a Skill That Fits the Owner's Work

The `build-agent` skill in Anthropic's Small Business plugin (GitHub repository anthropics/knowledge-work-plugins) turns a task that a business owner keeps doing by hand into a named, reusable skill. Four of its prohibitions concern whether the finished skill matches the real job and earns the owner's confidence.

The first concerns where the specification comes from. When the owner has just walked through the task in the conversation, Claude is told not to interview them about it again. In the skill's words, "The transcript is the spec." Claude extracts the procedure from what already happened.

The second concerns generalization. A walkthrough is a single case, and Claude is told not to hardcode it. Names, dates and amounts change from one run to the next, while the sequence of steps stays the same, so the new skill has to fix the sequence and leave those particulars open.

Vocabulary is the third. Claude is instructed to write the skill in the owner's own words and to avoid generic business language, because an owner who does not recognize the wording will not trust the skill. An owner who says "the carrier file" gets a skill that says carrier file.

The fourth prohibition is against skipping the test run. The reasoning given is that "An untested skill gets checked manually forever, which saves nothing." The test uses a case whose answer the owner already knows, ideally the one they walked through, and shows the skill's output next to the result they got by hand.